imageio 2.37.0 and imageio-ffmpeg 0.6.0 are two third-party components named in `THIRD_PARTY_NOTICES.md` of Anthropic's anthropics/skills repository on GitHub. Both are listed as licensed under the BSD 2-Clause License. The entry for imageio 2.37.0 reads "Copyright (c) 2014-2022, imageio developers", and the entry for imageio-ffmpeg 0.6.0 reads "Copyright (c) 2019-2025, imageio".